**Q: Here's my judge prompt for a Claude API eval: "Compare the human answer with the model answer and score each." Anything to add or remove?**

One addition and one removal. Add an instruction not to reward length for its own sake. Without it, LLM judges (models that score outputs) reliably prefer longer answers, which is called verbosity bias.

Remove the word "human". Telling the judge which response is the "reference", "baseline" or "human" one invites label deference, so leave such labels out and use neutral names. A revised opening could read:

```
Score Response A and Response B against the rubric below.
Do not reward length for its own sake.
```

The rubric itself should list specific checkable properties.